**A parser that trusts the first word of Claude's reply**

Some programs read the start of a response and assume a fixed shape. That assumption held when the opening was a prefill, the developer's own text in a final `assistant` message. Once the prefill is gone and the request merely asks for that shape, the opening is no longer guaranteed, so the program should examine the response's text before relying on it. Asking in this way is a system prompt instruction, sent in the Messages API's `system` field.